A ticket in a snow-plowing dispatcher's backlog reads: "Patch the token step to stamp in an issue time and an issuer name." The developer plans a wrapper that alters the identity tokens SPIRE gives the route-briefing service before they go to Anthropic.

No wrapper is called for. Workload Identity Federation requires the `iss` and `iat` claims on a JWT-SVID (the signed token that carries a SPIFFE workload identity), and SPIRE, the SPIFFE reference implementation, covers both.

SPIRE sets `iat` automatically, so that claim takes no work. The `iss` claim comes from the `jwt_issuer` setting on SPIRE Server:

```text
server {
    trust_domain = "prod.example.com"
    jwt_issuer   = "https://oidc-discovery.prod.example.com"
    # ...
}
```

This snippet shows only the relevant lines, not a full configuration. The `jwt_issuer` value must equal the `issuer_url` registered for the federation issuer with Anthropic.